**Q: I assumed that with Ex Parte connected to Claude, I could have the connector produce a fresh analytical report and refresh the court docket. Does it do that?**

It does neither. The Ex Parte connector reads reports that already exist; it does not generate new reports, and it does not automatically update court dockets. What it offers Ex Parte Enterprise users is review: you can look at existing analytical reports alongside the filings, and you can open the original documents through Ex Parte links. So if an analytical report on a U.S. patent-litigation matter is already in Ex Parte, you can read it next to the filings in Claude, with record permissions and document availability applying.